**Help, one cost row says `"amount": "41280.000000"`. Did we really spend forty-one thousand dollars?**

You spent $412.80 on that row. The cost endpoint of the Usage and Cost Analytics API (beta), `GET /v1/organizations/analytics/cost`, reports `amount` and `list_amount` in cents, as decimal strings with six decimal places. The `currency` field always reads `"USD"`, but the unit of the number is the cent, so divide by 100 to get dollars.

Since the value arrives as a string, parse it before doing arithmetic. In Python:

```python
from decimal import Decimal

dollars = Decimal("41280.000000") / 100  # 412.80
```

The same conversion applies to `amount` (after discounts, before credits) and to `list_amount` (at list prices).